Measuring how fast a Model Context Protocol (MCP) SDK responds to issues comes down to two intervals. The span from issue creation to first label gives the triage response time, and the span from the `P0` (critical) label to close gives the critical bug resolution time. Both tier metrics are computed from the standard issue triage labels, which MCP SDK repositories must use.